**Q: We grade a sample of our Claude app's live traffic nightly, and the score wobbles. When is a dip worth paging someone?**

Alert only on a real drop. Define that as a night's score more than two standard deviations below the trailing baseline, which is the average of recent nights. Two standard deviations is a bigger change than a normal night brings, so ordinary wobble doesn't fire the alert. What you're watching for is drift, a slow loss of accuracy as real inputs change. The figure of two standard deviations is a starting point, so tune it for your own traffic.